**We already handle flights in our app, and now I'd love to show people things to do once they land. Can Amadeus Travel Builder help with that, or is it only about planes and airports?**

Tours and activities are covered too. The Amadeus Travel Builder plugin for Claude includes a component named `activity-search`, which is for writing application code that calls the Amadeus Travel Builder APIs for tours and activities. Its marketplace listing mentions top activities at a destination, and it also mentions smart product recommendations that can be filtered by criteria such as traveler type, interests and price. For your app, that means code that could fetch a destination's top activities or narrow the recommendations by a traveler's interests.